share-person is the skill in the Bondery plugin for Claude that emails a contact card to one or more people. It needs Full access. The skill first shows a preview of the fields, then waits for the user to confirm both the recipients and the fields. Bondery is listed in the Claude marketplace as a personal relationship manager (PRM).